Two Claude API configurations can fail the same test case for unrelated reasons: one fetched the wrong document, and the other reasoned correctly but broke the output format. If the case demands retrieval, reasoning and formatting at once, both receive 0 and the cause stays hidden. That is acceptable when only an overall score is wanted. To explain the differences between variants, Claude Platform's eval health checklist points to the design it calls one capability per case.